# Annotated terminal session: asking Claude a question with `ant` and an API key

The session below shows a developer who holds a Claude API key and wants an answer without writing a program.

```bash
export ANTHROPIC_API_KEY="sk-ant-..."
```

*Note 1.* This line puts the key in the environment for this shell session only. No flag passes the key later, because the `ant` CLI reads `ANTHROPIC_API_KEY` by itself, as does the Anthropic SDK.

```bash
ant messages create \
  --model claude-opus-5-6 \
  --max-tokens 1000 \
  --message '{
    role: user,
    content: "What should I search for to find the latest developments in renewable energy?"
  }'
```

*Note 2.* `ant` had to be installed beforehand; choosing key authentication doesn't remove that step. The three flags supply the model, the token maximum, and the user message.

The CLI prints the Messages API response as JSON (the text is shortened here):

```json
{
  "model": "claude-opus-5-6",
  "id": "msg_01N1ycuCkM5Mzd7WhTU4fwST",
  "type": "message",
  "role": "assistant",
  "content": [
    {"type": "text", "text": "Here are some effective search strategies..."}
  ],
  "stop_reason": "end_turn",
  "stop_sequence": null,
  "stop_details": null,
  "usage": { "input_tokens": 21, "output_tokens": 305 }
}
```

*Note 3.* Claude's words are in the `text` field of a block inside the `content` array. The `role` value `"assistant"` marks the message as Claude's side of the conversation.

*Note 4.* `stop_reason` reads `"end_turn"` in this run, while `stop_sequence` and `stop_details` are both `null`. The `usage` object counts 21 `input_tokens` and 305 `output_tokens`.